**Reading what a Claude Tag allow rule actually covers**

After allowing `example.com` for a Claude Tag Bundle without naming methods or ports, the sample Create Bundle Domain response (Claude API, beta) reports `["GET", "HEAD", "OPTIONS"]` as `methods` and `[443]` as `ports`, the defaults for an allow. Its `condition`, a CEL expression this API is unable to set, comes back null. Together with `hosts` and `path_patterns`, these make five fields, and the response groups them in the object named `match`.